**Prepare the nodes before blocking sandbox internet access**

Having no DNS is part of what `egress.mode: closed` means, so a self-hosted Claude Managed Agents sandbox in that mode refuses to start when a DNS server on its node is within reach. The rule holds on every kind of Kubernetes cluster. If you use Azure Kubernetes Service (AKS), satisfy its `closed` mode requirements before anything else. The node services to turn off are LocalDNS on AKS and NodeLocal DNSCache, the latter of which may respond at the cluster DNS address too. Afterward, bring any `gke.dns` value in `cma-values.yaml` into line with the change.